Before connecting an AI assistant to his Zoho Mail account, a bookshop manager named Tom wants to know exactly which tools the connection offers. He expects a long list, with one entry for each mail task.

The Zoho Mail MCP connector, which lets AI assistants access and manage email using natural language, has a short list. Its page in the Claude marketplace on claude.com names four tools:

```
ZohoMCP_executeTool
ZohoMCP_getFeatures
ZohoMCP_getSchema
ZohoMCP_listTools
```

Every name begins with the prefix `ZohoMCP_`. None of the four is named after a mail task such as searching or sending, although the same page says the connector can search, read, organize and manage emails, folders and contacts. The page gives Tom the names only, without descriptions of the individual tools.